**Q: Do we have to copy our company's plugins onto every laptop for Claude Desktop, or can they come from a server?**

Both routes exist. Organization plugins and skills can be delivered over the network: return `allowedPluginMarketplaces` in the response from your bootstrap server, the HTTPS endpoint you host that gives each user their Claude Desktop configuration. The alternative is the filesystem, through the `org-plugins/` directory.

If you take the network route, note that marketplace entries naming a local command or helper are among the values the app applies only after the user approves them. For an `allowedPluginMarketplaces` entry, one approval covers its executable-related fields as a unit.